# Code review: a shell script that renames an RBAC Group (Claude API)

A teammate at a Claude Enterprise organization, the only kind with access to the RBAC Groups API, submitted this script to rename a role-based access control group through the Claude API's Update RBAC Group endpoint. The pull request description said: "Takes the group's current name. Needs a step to confirm that 'Engineering' is free."

```bash
curl https://api.anthropic.com/v1/organizations/rbac_groups/$OLD_GROUP_NAME \
    -H 'Content-Type: application/json' \
    -H "Authorization: Bearer $ANTHROPIC_API_KEY" \
    -d '{"name": "Engineering"}'
```

**Blocking: wrong value in the path.** The last URL segment is `rbac_group_id`, a string holding the ID of the group, such as `rbac_group_012rppKaSVsmTo6NqRDXQXNF`. The group's current name does not belong there.

**Optional: the availability check.** The API does not require it. Group names are not uniqueness-enforced, so the new name may match that of another group. Keep the check only if the team itself wants distinct names.

**Suggestion: the version header.** Leaving out `anthropic-version` is allowed, because the header is an optional string here. Anthropic's example request sends `2026-10-21`, and the revision follows it.

**Caveat for the README.** Groups with source type `"scim"`, which an identity provider provisions, cannot be changed through the API, so the script will not rename them.

Revised version:

```bash
curl https://api.anthropic.com/v1/organizations/rbac_groups/$RBAC_GROUP_ID \
    -H 'Content-Type: application/json' \
    -H 'anthropic-version: 2026-10-21' \
    -H "Authorization: Bearer $ANTHROPIC_API_KEY" \
    -d '{"name": "Engineering"}'
```